`clean_gone`, a command in the commit-commands plugin of anthropics/claude-plugins-official, gets the names of [gone] branches (deleted on the remote, still present locally) from this pipeline:

```bash
git branch -v | grep '\[gone\]' | sed 's/^[+* ]//' | awk '{print $1}'
```

`grep` keeps the lines containing [gone], `sed` strips a leading '+', '*' or space, and `awk` prints the first field, which is the branch name. Each name is then piped into a `while read branch` loop. The step handles both regular branches and worktree branches.